A small market research studio wants a bot that turns its Zoom focus groups into text while people are still speaking. Its engineer, Tomás, asks which approach can deliver the audio fast enough.

RTMS, Zoom's real-time media pattern for bots, is the answer in the Zoom plugin for Claude's event-subscription guide. The guide rates it very low latency and meeting-specific, best for AI transcription and recording bots, and warns of high setup complexity.

The skill chain is `zoom-rest-api` → `rtms`: get the meeting, wait for the webhook, then connect to RTMS. The webhook is `meeting.rtms_started`, and it carries the session ID needed to connect:

```javascript
if (event === 'meeting.rtms_started') {
  const { rtmsSessionID, meetingUUID } = payload.object;
  connectToRTMS(rtmsSessionID, meetingUUID);
}
```

In the guide's example, `connectToRTMS` opens a WebSocket to `wss://rtms.zoom.us/ws` and subscribes to media types such as audio and transcript.